**Our handler treats `indeterminate` as "waiting for approval", but we got it on a denied call. Is that a bug?**

It's a valid outcome. In Claude Managed Agents, under the `auto` permission policy, the `indeterminate` reason code can accompany either `ask` or `deny`. With `deny`, the tool-use event has these fields:

```json
{
  "evaluated_permission": "deny",
  "evaluation": {
    "type": "auto",
    "evaluated_permission": { "type": "deny", "reason_code": "indeterminate" }
  }
}
```

This means the server reached no determination and did not hold the call for approval, for example because the organization is out of credits or at a spend limit. Use `evaluated_permission`, not the reason code alone, to decide whether an approval is pending: only `"ask"` marks a paused call. A `user.tool_confirmation` for the denied event is rejected with a 400.